Four commits in the time it once took to ship one: that is how the speed-up at Gumroad was described after the company integrated Claude. Expressed as a percentage, the team's shipping pace rose by 300%. The figure is the claim of Gumroad's founder and CEO, Sahil Lavingia, as quoted in Anthropic's customer case study on the e-commerce platform for digital creators.